A technician at a plastics plant has thin evidence on three jobs: a newly installed molding machine with no repair record, an older one whose work orders say only "fixed," and a dark, blurry photo of a gearbox. The `breakdown-to-next-report` skill of the Claude for Manufacturing plugin gives Claude an instruction for each. For a new machine with no history, it falls back to the manual and to sibling assets of the same model. Where close-out notes, the free text a technician writes when finishing a work order, are terse or useless, Claude is to report the coverage honestly rather than over-reading "fixed." Where photos are ambiguous, it describes what is visible and does not assert a diagnosis from an unclear image. For the gearbox, she gets a description of what can be seen, not a named fault.